**Reaching the Claude Office add-in's console on a Mac**

An admin who needs JavaScript errors, the network tab or debug logs from the Claude Office add-in cannot simply press F12, because the add-in runs in an embedded WebView with no address bar and no built-in devtools key. On macOS, three things have to be switched on first: Office developer extras, Safari's Develop menu, and the Developer Tools allowlist in System Settings (Sonoma and later). Anthropic's `claude-for-msft-365-install` plugin lists these as three gates in its debug command and warns that the third is the one everyone misses. Once they are open, Safari Web Inspector can attach.